**Inventory-planner skill: velocity by variant**

The inventory-planner skill, part of Anthropic's small-business plugin, tells Claude to compute velocity (units sold per day) for each variant of a product, such as each size, rather than for the product as a whole. A product that sells well in one size and never in another looks healthy in aggregate. Meanwhile the good size stocks out and the bad size accumulates, and the product-level number reveals neither problem.